**Q: If I validate my encryption key through the Admin API instead of clicking Verify, do I get a different or more lenient test?**

No. For customer-managed encryption keys (CMEK), there is one key check with three entry points: the **Verify** button in the Claude Console, **Add** on claude.ai, and the Admin API's validate call. A key that fails one of them has a problem that switching to another won't get around. In the Claude Console, the failure appears as **Connection failed**.

The likely cause depends on where the key lives, so troubleshoot by provider. AWS KMS failures often involve the key policy. Google Cloud KMS failures can come from the organization label, domain restricted sharing, or the key version. Azure Key Vault failures can come from the organization tag, key type, role assignment, or vault network rules.